**Account binding of Claude Sonnet 5.6 thinking blocks**

The thinking blocks that Claude Sonnet 5.6 returns, which carry its reasoning, work only in the account that produced them or in a linked account. When they are sent from any other account, the API drops them. A stored conversation should therefore be replayed through its original account. This is a change for Messages API code migrating from Claude Sonnet 5, Claude Sonnet 4.6, Claude Sonnet 4.5, Claude Sonnet 4 or Claude Haiku 4.5.